**Spotting the block that breaks a reply to Claude's running code**

The JSON message below returns customer revenue data to the Claude API and then asks a follow-up question:

```json
{
  "role": "user",
  "content": [
    {
      "type": "tool_result",
      "tool_use_id": "toolu_01",
      "content": "[{\"customer_id\": \"C1\", \"revenue\": 45000}]"
    },
    { "type": "text", "text": "What should I do next?" }
  ]
}
```

It is invalid if `toolu_01` was issued by code and is still awaiting its result. Deleting the `text` block and keeping the `tool_result` unchanged yields a valid message. The requirement comes from programmatic tool calling, the feature that lets Claude's scripts invoke tools under code execution version `code_execution_20260120` or newer.